**First commands of a programmatic-access tunnel install**

Creating two folders, entering the project directory and changing one folder's owner is how installing a Claude Platform MCP tunnel (research preview) with programmatic access on Docker Compose begins:

```bash
mkdir -p mcp-tunnel/{config,data}
cd mcp-tunnel
sudo chown 65532:65532 data
```

The last line exists because the containers must be able to write to `data/` and do not run as root. Their user is UID `65532`.